Three separate questions have three separate answers when customers of a Claude Platform vendor apply to Anthropic for zero data retention (ZDR). Who among those end customers may use ZDR on Covered Models? Anthropic's approval decides that. What brings ZDR to those models? The Platform Zero Data Retention terms extend it to the Covered Models they cover. And where does the ZDR originate? It is provided by the vendor's Legacy ZDR arrangement.